A graduate student is computing error bars on results from the Claude Cookbooks `desk_agent` eval. He has two worries: leaking answers to the model, and resampling related tasks as though they were unrelated.

Calling `load_items("final")` returns the tasks as dicts. His loop may read `id`, `type`, `level`, `cluster`, `claim_id` and `user_turn`, and of these only `user_turn` goes to the model. The `key` field and any field starting with `_` belong to the tools and graders.

```python
for item in load_items("final"):
    to_model = item["user_turn"]
    resample_by = item["cluster"]
```

For the error bars, `cluster` is the unit to resample by. Pre-screen tasks at the same repair shop share one cluster, while every other task forms a cluster of its own.